**My `anthropic_beta_external_storage` apply went through fine. So how do I get a workspace to start writing to the bucket?**

Creating the storage is not enough on its own; you have to attach it to a workspace. In the Anthropic Terraform provider you do that with `inference_data_privacy` on the `anthropic_beta_workspace` resource. Anthropic writes inference data to your bucket from each workspace the storage is attached to, so that attachment is what puts the storage to use. One condition to keep in mind: if you bound the storage to a user profile with `user_profile_id`, it can be attached only to Workspaces that have that profile.